The cloud recording flow for the Zoom Video SDK on Windows, as laid out by the partner-built Zoom plugin in Anthropic's `knowledge-work-plugins` repository, has four steps:

1. Check `canStartRecording()`.
2. Start recording with `startCloudRecording()`.
3. Handle consent in the `onCloudRecordingStatus()` callback.
4. Stop recording with `stopCloudRecording()`.

The check comes first, before any attempt to start, and consent is dealt with after the start call.